The volunteer who handles outreach for a community theater has built a season-announcement campaign with the Intuit Mailchimp plugin for Claude. The layouts look right and the board has approved the wording. Her question now is practical: how does this get from her screen to the people who buy tickets?

Sending goes through a Mailchimp account. The plugin's Claude marketplace listing puts it this way: "Ready to send? Simply connect or create a Mailchimp account to import your assets and reach your audience." That gives her two routes. If the theater already has an account with Mailchimp, she connects it. If it has none, she creates one. In both cases the account is where the campaign's assets are imported, and it is how the announcement reaches the theater's audience.